A concert venue's FAQ bot crashes now and then when reading Claude's request to search event information. The Python code takes `response.content[0]` and reads its input, assuming the first item is always the tool call.

That assumption is the bug. In a Claude Messages API response, the `tool_use` block, which holds the call's ID and arguments, doesn't always come first. The code should scan the content by type. With the Anthropic Python SDK, where `response` comes from `client.messages.create` and `search_events` is the developer's own lookup function:

```python
tool_use = next(
    (block for block in response.content if block.type == "tool_use"),
    None,
)
if tool_use is not None:
    results = search_events(tool_use.input["query"])
```

The `None` default and the check cover a reply with no tool call. The function's `search_result` blocks, which Claude can cite, then go back in a tool result using `tool_use.id`.